**From dollars to tokens**

After seeing what each claude.ai project cost, you may want to know how many tokens it consumed. Keep the dates and the group-by values `claude_project_id` and `tags.claude_project[cost_code]` unchanged, stay within 31 days as with the cost request, and read `usage` rather than `cost` from each row. The destination is the Usage and Cost Analytics API's usage endpoint. Claude Enterprise organizations with access to project tags can group this way while the feature is in beta.